**What's the most thorough code review Claude Code can run, and is it free?**

For a deep review, run `/code-review ultra`, the preferred invocation; `/ultrareview [PR or branch]` is an alias for it. It runs a deep, multi-agent code review in a cloud sandbox.

The argument decides what gets compared. Give it a PR reference to review that pull request, or give it a base branch or commit to change the comparison base.

On cost, Pro, Max and Ultra plans include 3 free runs. After those are used, further runs require usage credits.